# Troubleshooting: the compiler can't find an error type in the Anthropic Go SDK

**Symptom.** A Go program calls `client.Messages.New(ctx context.Context, params anthropic.MessageNewParams)` in the Anthropic Go SDK (anthropic-sdk-go). The call sends POST /v1/messages and returns `(*anthropic.Message, error)`. While writing error-handling code around it, you name one of the SDK's error types and are unsure which package it belongs to, or the build reports it as undefined.

**Check the package prefix.** The error response types are defined in the SDK's `shared` package:

- General types: `shared.ErrorResponse`, `shared.ErrorObjectUnion` and `shared.ErrorType`. Of these, `shared.ErrorType` is also a params type.
- Error objects: `shared.APIErrorObject`, `shared.AuthenticationErrorObject`, `shared.BillingErrorObject`, `shared.GatewayTimeoutErrorObject`, `shared.InvalidRequestErrorObject`, `shared.NotFoundErrorObject`, `shared.OverloadedErrorObject`, `shared.PermissionErrorObject` and `shared.RateLimitErrorObject`.

The exception is `ErrorCode`, which lives in the `anthropic` package and is written `anthropic.ErrorCode`.

**Check the suffix.** A second family of response types in `shared` has names that end in `ErrorDetails` rather than `ErrorObject`. The package defines `shared.ErrorDetailsUnion` and many specific types, among them:

- `shared.ClaudeCodeVersionTooOldErrorDetails`
- `shared.CMEKKeyDisabledErrorDetails`
- `shared.EnforcedSpendLimitReachedErrorDetails`
- `shared.InferenceGeoRequiredErrorDetails`
- `shared.OrganizationOnHoldErrorDetails`
- `shared.RampLimitExceededErrorDetails`
- `shared.RequestBodyTooLargeAfterDecodingErrorDetails`
- `shared.SandboxEgressRestrictedErrorDetails`
- `shared.SkillNameTakenErrorDetails`

**Check for similar names.** `shared.RateLimitErrorObject` and `shared.RampLimitExceededErrorDetails` look alike but are separate types from the two families. The two union types, `shared.ErrorObjectUnion` and `shared.ErrorDetailsUnion`, are also distinct. Capitalization matters too: the CMEK types begin with the uppercase letters `CMEK`, and the API error object is spelled `APIErrorObject`.